**Briefing: scope, references and output of debug-zoom-integration**

**What it is.** debug-zoom-integration is a skill, a SKILL.md file of instructions for Claude, inside the partner-built Zoom plugin in the anthropics/knowledge-work-plugins repository on GitHub.

**When does it apply?** The description in its frontmatter, the metadata block at the top of the file, says: "Use when auth, webhooks, SDK joins, MCP transport, or real-time media workflows are failing and you need to isolate the layer before proposing a fix." That sentence names five kinds of failure and sets a sequence in which the failing layer is identified first and the fix comes afterward. MCP stands for Model Context Protocol, and the plugin bundles Zoom MCP connectors, which are defined in its `.mcp.json` file.

**Invocation setting.** The same frontmatter carries the line `user-invocable: false`.

**Where does it route?** While debugging, the skill points to seven Zoom reference areas. Two have SDK in their names, `meeting-sdk` and `video-sdk`. The other five are `oauth`, `rest-api`, `webhooks`, `rtms` and `zoom-mcp`.

**What does it deliver?** The skill defines a four-part output for a debugging session, listed in this order:

| Position | Output part |
|---|---|
| 1 | Most likely failing layer |
| 2 | Ranked hypotheses |
| 3 | Short fix plan |
| 4 | Verification steps |

The order of the output matches the aim in the description, since the failing layer is named before the fix plan appears.